**Claude web search: the May 27, 2025 update**

Web search in Claude, which lets Claude search the internet to give more current answers, became available globally on all Claude plans, according to an update Anthropic dated May 27, 2025. The update was added to the original March 20, 2025 announcement, which had limited the feature preview to paid users in the United States.